**The full-page New scheduled task form in Claude Code**

**New scheduled task** is the title of a full page that sometimes opens in place of the creation dialog when you create a Claude Code cloud scheduled task (formerly called a routine, in research preview) on the web. It has four fields:

- **Name**
- **Instructions**: the prompt, with the model, effort level (if the model offers one), repositories and environment chosen in the same box
- **Select a trigger**: **Schedule**, **GitHub event** or **API**, with **Add another trigger** for combining them
- **Connectors**: every connected connector is included by default, so remove those the task doesn't need